**Q: We didn't run analytics for this household. Will Risk & Scenario Analysis just say "pending" in the Claude for Financial Advisors drift report?**

It will not appear at all. The drift-analysis template in the portfolio-rebalance-review skill includes Risk & Scenario Analysis only when the analytics pass ran, and its rule is that a read that did not happen is omitted, never marked "pending".

When the pass did run, two further rules apply. Every figure is the analytics platform's own, quoted rather than recomputed. Each one is also paired with the reference named in the report's Data Note, such as a dated investment policy statement (IPS) or an assigned model.